A podcast hosting company sends nightly bulk jobs to Claude to summarize episode transcripts. The developer logs each job's ID in a spreadsheet by hand, several rows are missing, and he wants an admin screen showing every job and where it stands.

Those jobs are Message Batches, groups of Messages API requests processed asynchronously, and Claude Platform can enumerate them for him. In the Anthropic Python SDK, the method is `client.messages.batches.list`:

```python
import anthropic

client = anthropic.Anthropic()

for batch in client.messages.batches.list(limit=20):
    print(batch.id, batch.processing_status)
```

Each item carries the batch's `id` and its `processing_status`, the two columns his screen needs. The loop does not stop after twenty items. Iterating the value that `list(limit=20)` returns auto-paginates, meaning the SDK moves on through every page, so the loop covers all of the batches without any paging code from him.